A team that wants its Claude Managed Agents agent to work from tailored best-practices guidance can attach that context to the agent's configuration, where it is provided with progressive disclosure. As many as 500 such items fit on one agent. They are called skills, and they go in the optional `skills` array when the agent is created with `agents.create()`.